**Comparison: Travis Bryant's two account-scoring rubrics in Claude Cowork**

To score Anthropic's mid-market accounts with Claude Cowork, sales leader Travis Bryant worked with Claude to define two rubrics instead of one. Both had five dimensions, but they served different parts of his 4,000-account book.

| | Tech rubric | Industries rubric |
|---|---|---|
| Accounts covered | Tech companies that are no longer startups but not yet large enterprises | Everything else, from financial services and healthcare to retail and manufacturing |
| Number of dimensions | Five | Five |
| Dimensions Bryant names | Agent opportunity, internal transformation, AI commitment, white space against existing spend, industry fit | Examples include knowledge-worker density and public AI commitments |

Bryant lists all five tech dimensions but gives only examples for industries. He explains knowledge-worker density by contrast: it can be very high at a law firm, and it is lower in manufacturing because so many employees are on the shop floor. For public AI commitments he specifies the measure, which is mentions on the company's open jobs page.

Commitment to AI figures in both rubrics. It is named "AI commitment" on the tech side and "public AI commitments" on the industries side.

After the scoring run, Bryant had Claude Cowork build an interactive dashboard from the results. Each account executive (AE) opens their territory by clicking its pie slice, which shows accounts in score order together with the rationale written for each dimension. For prospecting, hovering over an account reveals potential use cases and comparable case studies. Bryant credits this dashboard with making the scores a working sales tool.